**Recovering details that a single-pass summary left out**

Important details sometimes go missing when a legal document is summarized through the Claude API in one request, even though the whole text fit in Claude's context window. Summarizing the document in chunks and then combining the chunk summaries often brings those additional details into the final result. A document of that size doesn't strictly require the approach. Documents beyond the context window do, and so does the joint summarization of multiple related documents. The approach is called meta-summarization.